Whether an organization wants no prompt caching in Claude Code or wants a say in how long the cache lives, an administrator can set it for the whole organization. Removing caching, so that the API stops reusing previously processed context for any model, calls for `DISABLE_PROMPT_CACHING` with the value `"1"`; turns then become slower and more expensive. Controlling the lifetime of the main conversation's cache calls for `CLAUDE_CODE_PROMPT_CACHE_TTL` instead. Both are environment variables, and both belong in the `env` block of managed settings.